**Keeping one VM across the turns of a session**

An active managed-agent session can hold on to the same VM from turn to turn in the Vercel self-hosted sandbox quickstart (anthropics/claude-quickstarts). The webhook function achieves this by storing `session_id → sandbox_id`, picking up the still-running sandbox when another `run_started` event arrives, and calling `extendTimeout()` on it. This behavior has a condition: the variables `KV_REST_API_URL` and `KV_REST_API_TOKEN` must be set, which means a Vercel KV store is attached.